Priya leads a small team that has been asked to connect a ticketing system to AI applications. Her notes mix up rule documents, libraries, debugging aids and sample code, and she can't tell what belongs to the standard.

The Model Context Protocol (MCP) comprises four projects, and each fills a different need. The MCP Specification (modelcontextprotocol.io/specification/latest) sets out the implementation requirements for clients and servers. The MCP SDKs implement MCP in different programming languages. The MCP development tools, which include the MCP Inspector, help in developing servers and clients. The MCP Reference Server Implementations at github.com/modelcontextprotocol/servers are reference implementations of MCP servers, the programs that provide context.

Priya can read the specification for requirements, choose the SDK for her team's language, develop with the tools, and study the reference servers as examples.